The `/consent` command belongs to the Claude for Microsoft 365 Install plugin for the Claude Office add-in. It provides Azure admin consent URLs. Those URLs serve a one-time approval at the tenant level, and the approval covers two things: Entra SSO (single sign-on) and Outlook Graph access. Walking through Azure admin consent is one of the plugin's stated setup jobs.